**Ready pods are not the final test of an MCP tunnel**

The connection check for a Claude Enterprise MCP tunnel on Kubernetes looks at pod readiness and at `relay authenticated` lines in the `tunnel-client` log. Passing it establishes that the pods are Ready and that Anthropic accepted the connect token. It leaves two things unproven: that the tunnel domain is right, and that the certificate is right. Those are confirmed only when Claude calls a tool end to end through one of the tunnel's connectors, so plan that call as part of every setup.